**Claude Tag on Slack Enterprise Grid**

Claude Tag setup on Slack Enterprise Grid needs two Slack actions to install the Claude app instead of one. First, a Slack Org Owner or Org Admin installs the app once for the entire Slack organization. Second, that admin adds the installed app to each workspace where people will use Claude. When both are done, an Owner in the Claude organization pairs the whole Grid, linking it to the organization with a single Grid-wide pairing code.